Priya maintains a folder of internal plugins for her company's Claude Enterprise organization. Before anyone hooks it up to claude.ai, she wants to know whether it would load, and she wants no half-finished copy saved anywhere.

The Plugins API has a dry run for this: Validate Plugin Marketplace Archive. She zips the marketplace directory (the folder of plugins described by `marketplace.json`) and uploads it. The endpoint checks whether that marketplace would synchronize into claude.ai, and it neither connects nor stores it.

```bash
curl https://api.anthropic.com/v1/organizations/plugin_marketplaces/validate_archive \
    -H 'Content-Type: multipart/form-data' \
    -H 'anthropic-version: 2026-10-21' \
    -H "Authorization: Bearer $ANTHROPIC_API_KEY" \
    -F 'archive=@/path/to/archive'
```

The method is `POST`, and the key must be an Admin API key with the `read:plugins` or `write:plugins` scope. The Plugins API is offered to Claude Enterprise organizations only, excluding those with HIPAA readiness enabled.